**How to serve a custom tool from a Python worker in Claude Managed Agents**

A custom tool in Claude Managed Agents (beta) is one that your code executes. To have a self-hosted sandbox worker execute it, declare the tool on the agent and then register its implementation with the worker.

First, add a `custom` entry to the agent's `tools`:

```json
{
  "type": "custom",
  "name": "get_order_status",
  "description": "Look up an order in the internal fulfillment system by order ID.",
  "input_schema": {
    "type": "object",
    "properties": {
      "order_id": { "type": "string", "description": "The order ID" }
    },
    "required": ["order_id"]
  }
}
```

Second, write an async function with the same name, decorate it with `@beta_async_tool`, and hand it to the Python SDK's `EnvironmentWorker` next to the built-in toolset:

```python
import asyncio
import os
from anthropic import AsyncAnthropic, beta_async_tool
from anthropic.lib.environments import EnvironmentWorker
from anthropic.lib.tools.agent_toolset import beta_agent_toolset_20260401


@beta_async_tool
async def get_order_status(order_id: str) -> str:
    """Look up an order in the internal fulfillment system by order ID."""
    return f"Order {order_id}: shipped"


async def main() -> None:
    environment_key = os.environ["ANTHROPIC_ENVIRONMENT_KEY"]
    environment_id = os.environ["ANTHROPIC_ENVIRONMENT_ID"]
    async with AsyncAnthropic(auth_token=environment_key) as client:
        await EnvironmentWorker(
            client,
            environment_id=environment_id,
            environment_key=environment_key,
            workdir="/workspace",
            tools=lambda env: [*beta_agent_toolset_20260401(env), get_order_status],
        ).run()


asyncio.run(main())
```

Before launching, set `ANTHROPIC_ENVIRONMENT_KEY` and `ANTHROPIC_ENVIRONMENT_ID`. The key is used twice, once as the client's `auth_token` and once as the worker's `environment_key`. Create `/workspace` ahead of time as well, since the working directory has to exist when the worker starts. Check that the `name` in the JSON and the registered tool agree; both are `get_order_status` here. The function body runs on the worker host and can call anything the sandbox can reach.